# Timeline of a run: which file acts when

This sequence follows one run of the fraud-detection skill from Anthropic's anthropics/healthcare repository, which screens Medicare/Medicaid claims and produces cited investigation referrals.

**Throughout.** The entry file, SKILL.md, orchestrates the workflow. It never does the math itself.

**Before detection.** On a first run or a new quarter, `scripts/fetch-reference.js` populates `$CLAUDE_HEALTHCARE_DATA/fraud-detection/data-cache/reference/` with NCCI/MUE, LEIE, PFS and enrollment data, versioned by date-of-service quarter. `scripts/reference-data.js` is the module that later loads it.

**Workflow start.** Claude calls the Workflow tool on `workflows/investigate.js`, a Claude Code dynamic Workflow with three stages: Detect → Adjudicate → Synthesize.

**Detect.** The sweep `scripts/screen.js <corpus.duckdb> <quarter> <lob>` runs all the detectors without a single model call. Every detector lives in its own deterministic module, `scripts/dNN-*.js`, and emits the shared Finding shape. `scripts/pipeline.js` orders the work as run → gate → roll up → rank → `referrals.json`.

**Adjudicate and Synthesize.** Agents review the judgment-required findings and then write a narrative for each provider.

**Stage merge.** The workflow sandbox has no filesystem, so Claude saves its return to `workflow-result.json`, and `scripts/apply-stages.js` merges it into `referrals.adjudicated.json` and `referrals.final.json`.

**Rendering.** Three scripts run in a fixed order: `render-packet.js --all`, then `render-dashboard.js`, then `render-xlsx.js`. Running the dashboard before the packets would leave provider rows unlinked, because a row links only to a packet file that already exists.

**Afterwards, optionally.** The final step, "Close the loop", follows `PROPOSE-DETECTORS.md` to mine the finished run for new detector candidates and for payer-specific checks to apply at adjudicate time.